`tseslint.configs.recommendedTypeChecked` is the replacement for `tseslint.configs.recommended` that the React + TypeScript + Vite template README in Anthropic's archived anthropics/riv2025-long-horizon-coding-agent-demo recommends when developing a production application. The swap turns on type-aware lint rules. `strictTypeChecked` is offered as an alternative for stricter rules, and `stylisticTypeChecked` is an optional addition for stylistic rules. All three are spread into the `extends` array:

```js
extends: [
  // Other configs...

  // Remove tseslint.configs.recommended and replace with this
  ...tseslint.configs.recommendedTypeChecked,
  // Alternatively, use this for stricter rules
  ...tseslint.configs.strictTypeChecked,
  // Optionally, add this for stylistic rules
  ...tseslint.configs.stylisticTypeChecked,

  // Other configs...
],
```